**What exactly gets collected when I take one of these Anthropic interviews? Just my answers?**

More than the answers alone. For a session of Anthropic Interviewer (the research survey tool on Claude Free, Pro, Max and similar consumer products) completed on or after September 29, 2026, Anthropic collects four kinds of information:

- the responses you give during the interview
- any survey or study metadata associated with it
- associated account data
- metadata about your participation, such as timestamps and session identifiers

Anthropic's collective name for all of this is "Study Participation Data". If you want more detail on how that data is handled, Anthropic's Privacy Policy is the place to look.